The rewrite of a library-catalog product has shipped under the name `acme/api`, and the legacy code now lives at `acme/api-v1`. Claude should write only to the rewrite, but its Bundle, the unit granting Claude access in Slack, held `acme/api` from before the rename.

With Update Bundle Repositories in the Claude Tag API (beta, Claude Enterprise organizations only), the obvious write access list `["acme/api"]` returns `repository_renamed`, mapping `acme/api` to `acme/api-v1`. Sending `["acme/api-v1"]` changes nothing, since that is the repository already held. Listing both names grants both repositories. Reaching only the rewrite takes two requests, in this order:

```json
{"repositories": ["acme/api", "acme/api-v1"]}
```

```json
{"repositories": ["acme/api"]}
```

Between the two requests, the Bundle grants write access to both repositories.